**Prerequisites on the poller machine and in the image**

Before you start a Claude Managed Agents (beta) spawn-script setup, check two places separately, because their requirements differ. The poller host claims work and runs the example script, which parses the work item's JSON, so that machine requires `jq`. The sandbox is built from a base image you choose, and that image has to supply `/bin/bash`. The image build also calls `curl`, though only to download the `ant` CLI.